A developer building a hiking-trail planner asks Claude to install a mapping library and fetch elevation data from a public site while running its analysis. Neither step works.

The planner uses the code execution tool on the Claude API, which runs Claude's Bash commands and Python code in a sandboxed container. Internet access in that container is completely disabled for security, and no outbound network requests are allowed. As a result, Claude can't download or install additional packages at runtime, and only the pre-installed libraries are available.

The design has to change in two ways. The analysis should rely on what ships in the sandbox, such as pandas, numpy and scipy for computation and matplotlib for plots. The elevation data has to reach Claude some other way: the developer's own server can fetch it and supply it as an uploaded file, which the tool can process.